Cache reads, the tokens that prompt caching serves from the cache, are billed at a share of base input price that changes from model to model:

| Share of base input price | Models |
| :---- | :---- |
| 10% | Claude Opus 5 |
| 5% | Claude Opus 5.6, Opus 5.5, Sonnet 5.6, Sonnet 5.5 |
| 2.5% | Claude Fable 5.2, Mythos 5.2, Fable 5.1, Mythos 5.1 |

A single percentage therefore cannot be used across all Claude models.